The developer of a newsroom's request filter likes strict validation. Her schema lists four kinds of message content, and anything else in a reporter's conversation with Claude makes the service turn the request away.

That design conflicts with the Inference hooks protocol for Claude Enterprise organizations, in which Anthropic posts governed requests to an AI security server and gets back an allow or deny verdict. Besides `text`, `tool_use`, `tool_result`, and `attachment`, a transcript can contain a block whose `type` the server doesn't recognize. Such a block is a forward-compatible addition, and `type` is the only field it guarantees.

The policy may inspect any other fields that are present, but it must not reject the request because the type is unfamiliar. In Python, she can still gather string values for scanning:

```python
def unknown_block_strings(block):
    return [v for k, v in block.items() if k != "type" and isinstance(v, str)]
```